When a task needs code or files, Claude carries it on in an Anthropic-managed cloud sandbox, even though the conversation began as a chat. This pattern, with chat as the starting point for every conversation and the sandbox used once code or files are required, belongs to Unified Claude. Anthropic offers it to Claude Enterprise organizations as a single experience covering chat and Cowork.